**Path-based and port-based servers and the limits of TXT records**

Some Model Context Protocol (MCP) servers are path-based or port-based, so a discovery method that operates only at the domain level would not work for them. That limitation counted against DNS TXT records, in the style of DKIM or SPF, when discovery options were compared for MCP Server Cards, the metadata documents that clients read before connecting. SEP-2127 (created 2026-01-21, now Final and historical) lists the approach under the name DNS-based discovery and describes it as too restrictive.